The Safety Check column in the raw_data tab of the TRES Finance Asset Roll Forward report (`ASSET_ROLL_FORWARD`) holds True or False. False means that Opening + Inflows - Outflows - Fees does not equal Closing. The tres-report-analyzer playbook for Claude Code asks Claude to report total rows, the pass rate and each failing row with its asset, wallet and gap amount. Claude also lists the top 5 assets by absolute inflow volume and by absolute outflow volume, and gives the total internal transfer volume.